To read a Workspace's geo settings through the Claude API, call Get Workspace and look at three values grouped together in the returned `Workspace` object. The example response gives `"us"` for `workspace_geo`, `"global"` for `default_inference_geo`, and `"unrestricted"` for `allowed_inference_geos`; these are sample values for one Workspace. None of the three is a top-level field, since all are nested in the object named `data_residency`.